**"has already been redeemed": can I ask for the token to be reset?**

*Chatty beginner here! My Claude retry on a message thread went through, I wanted to try it once more with the same token, and now I get a 400. The 5 minutes aren't even up.*

Time left on the clock doesn't help in this case. In the fallback credit beta (header `fallback-credit-2026-07-01`), a refusal can carry a token that you redeem by retrying on another model, and a token from a message thread works once. After that first use, the API answers with this `invalid_request_error`:

```text
fallback_credit_token: has already been redeemed; retry without it
```

Do what the message says: remove the token and send your next attempt without it.